# Glossary: terms for managing Claude Tag plugins by API

**Claude Tag Bundle.** A Bundle supplies Claude with tools in the Slack channels and workspaces that it's attached to. Its ID begins with `capp_`.

**Plugin.** A Bundle can load plugins into Claude's sessions, and each plugin contributes components such as skills, hooks, and MCP servers. Plugin IDs begin with `plugin_`. Uploading a plugin or editing its contents is a job for the Plugins API, which is separate from the Claude Tag API.

**Bundle plugins endpoints.** These are the Claude Tag API endpoints for getting a Bundle's plugin list and updating it. The Claude Tag API is in beta, with the beta header `experimental-claude-tag-2026-10-21`, and only Claude Enterprise organizations can use it. In the Python SDK, the two calls are `client.beta.organization.claude_tag.bundles.plugins.retrieve` and `client.beta.organization.claude_tag.bundles.plugins.update`. An update overwrites the entire list, so any plugin missing from the request is removed.

**Claude Tag Bundle rules and limits.** This set of rules determines which plugins are eligible to join a Bundle, and it also covers entry rules and limits. Having a valid plugin ID is no guarantee of success, because the API refuses a plugin that fails the conditions for adding plugins.

**Organizations with restricted changes.** Claude Tag uses this name for the group behind the warning that some organizations can't add plugins. An organization that stores its data outside the US belongs to the group, though the group isn't defined by that case alone. After removing plugins, such an organization might be unable to add any of them back.

**Claude Tag Activity Feed events.** Changing a Bundle's plugins records an event, and that event appears in the list of Claude Tag Activity Feed events. Look there to identify what a plugin change records.